**Q: I've reviewed plenty of thin valuation work. What standards does the initiating-coverage skill set for the comps table, the sensitivities and the price target?**

Task 3 (Valuation Analysis) of the initiating-coverage skill, in Anthropic's financial-services repository, gives Claude explicit rules against shortcuts. The comparable companies table must carry a statistical summary with the max, 75th percentile, median, 25th percentile and min. The sensitivity analysis tab must cover multiple scenarios for WACC (weighted average cost of capital) and terminal growth. The price target has to be researched and justified with a specific methodology. Two things are ruled out directly: skipping the comparable company analysis, and building a simplified discounted cash flow (DCF) analysis without sensitivity.